**Q: I'm new to Claude Code and nervous about the slash-command menu. If I click a command in the autocomplete list, it runs straight away, doesn't it?**

Not since Claude Code 2.1.162. Clicking used to run the command immediately, but from that version a click fills the slash command into your prompt, and you press Enter to run it.

Two other interface changes came in the same release. The `/effort` command now confirms when the level you chose will persist as the default for new sessions. Remote Control also moved: it appears as a persistent pill in the footer, with a link to the session, where previously it was a startup message.